An operations engineer already has a script that shows past export jobs on her organization's Zoom account. Her manager now asks for two more buttons: one to start a new export or deletion, and one to call off a deletion that was filed by mistake. Does she need a different permission?

She does. The partner-built Zoom plugin (anthropics/knowledge-work-plugins) lists, in its reference of classic OAuth scopes, the Zoom Account scope `data_request:write:admin`, which "Allows creation and modification of data requests". Two of its APIs are absent from the read scope: Create data (export/deletion) request and Cancel data deletion request.

It also carries all three APIs of `data_request:read:admin`: listing data request history, listing downloadable files for an export data request, and getting the download link for a data access request file. The write scope therefore covers both her old script and the new buttons.